A brewery's operations developer likes to fix messy infrastructure by tearing it down and building it again. She plans the same trick for the brewing-schedule Slack channel, assuming that Claude will pick up where it left off once the channel is recreated.

That assumption is wrong for Claude Tag, whose API is in beta for Claude Enterprise organizations. Destroying an `anthropic_beta_claude_tag_slack_channel` resource removes the channel from Claude Tag together with its sessions and its memory. The removal can't be undone.

The resource's `deletion_protection` argument is on by default and makes such a plan fail, which gives her a chance to reconsider. If she only needs different behavior, she can edit `settings` on the existing resource and apply. If she wants Terraform to let go of the channel while everything in it survives, a `removed` block or `terraform state rm` does that without destroying it.